Shell scripts, GitHub Actions workflows and Claude Code can all manage Claude API resources through the same program: the `ant` CLI. It serves automated callers as well as developers typing commands. One caveat affects automated use of `ant apply`, available from CLI version 1.30.0. With no terminal attached, it shows the plan and then stops with this message:

```text
cannot ask for confirmation without a terminal; re-run with --yes to apply, or --dry-run to see the plan only
```

A script therefore passes `--yes` to make the changes or `--dry-run` to print them only.